During a code review, Tomás flags every line that prints to the terminal in a colleague's inventory service, which an AI assistant reaches over HTTP. He remembers a rule that such printing breaks these integrations, and he asks for all of it to be rewritten.

The rule he remembers is real but narrower. The service is a Model Context Protocol (MCP) server, and the logging rule depends on how the server communicates. For HTTP-based MCP servers, logging to standard output (stdout) is fine, because it doesn't interfere with HTTP responses. The colleague's `console.log()` calls can stay.

The ban covers STDIO-based (standard input/output) servers, where writing to stdout corrupts the JSON-RPC messages and breaks the server. If the team builds a STDIO-based TypeScript server later, that one should use `console.error()` or a logging library that writes to stderr or files.